**`ant auth login` for local development**

`ant auth login` is the recommended way to authenticate to the Claude API during local development. It belongs to `ant`, the Claude command-line tool, which must be installed first.

```bash
ant auth login
```

Running the command opens your browser. On the first sign-in you select an organization, if you belong to more than one, and after that a workspace.